**Pinecone plugin for Claude Code: natural-language requests**

The Pinecone plugin for Claude Code does not limit users to slash commands such as `/pinecone:query`. Users can also ask Claude directly, in natural language, to work with their Pinecone vector database. The plugin's marketplace listing gives two example requests: "list my Pinecone indexes" and "create a new index for my embeddings model."